A new hire studying how to simplify a support bot wants to see a finished to-do list rather than general advice. Which specialist goes first, and why? The as-tool plan for the support-desk example in Anthropic's single-agent-loop-kit (audit date 2026-10-09) set this default order, with merges before folds before as-tool changes and higher traffic first within a group:

1. Merge `orders` and `shipping` into one subagent (56% of traces).
2. Fold `returns` into a skill plus tools (25% of traces). As the first fold, it also turns the router into the main agent.
3. Fold `account` (15% of traces).
4. Call `diagnostics` as a tool with a structured result (12% of traces).

The percentages are shares of recorded conversation traces. The plan expected the merged orders and shipping agent to earn the verdict `fold` in turn.